**Q: What does the Skills view in Claude Tag analytics actually display? Raw counts, labels, both?**

Both. The Skills view, which Anthropic announced as a beta on October 26, 2026, includes a table called Skill health. That table lists runs, meaning how often Claude has run each skill attached in the organization's Slack channels, and it uses three statuses: Active, Rarely used and Unused. The run figures give the numbers, while the statuses sort skills by how much use they see, which makes the unused ones easy to pick out when deciding what to take off.